**Cleaning up vaguely named keys**

An organization on Claude Platform has accumulated API keys with names that no longer say what they're for. A script can read each existing key, rename the unclear ones to something meaningful, and change the status of those that need it. Those three actions (reading, renaming and changing status) are the complete set that the Admin API offers for existing API keys. A cleanup plan that also calls for new keys needs the Claude Console for that part.